Google Ads by Markifact is a plugin listed in the Claude marketplace. Its maker is Markifact, and its purpose is to let a user create, manage and report on Google Ads from within Claude. The marketplace files the plugin under two categories, Marketing and APIs, and its page offers an "Add to Claude" link.